Dispatchers at an elevator-repair firm kick off Claude tasks from Slack, while field leads start Cowork jobs in a browser. A developer collecting transcripts of this work first searched the laptops and found nothing to copy.

These are remote sessions, and the Compliance API's remote session endpoints return their transcripts. The category includes Cowork sessions started on claude.ai web or mobile and Claude Tag sessions started in Slack. Remote sessions run in the cloud in Anthropic-managed environments. Claude Tag has a further option: its sessions can also run on a self-hosted runner pool.

The collector should call the remote session endpoints with a Compliance Access Key that carries the relevant scope. They serve Claude Enterprise data only, and they carry a second request budget on top of the rate limit shared by all `/v1/compliance/*` endpoints.